Elliot, a designer who sometimes edits front-end code, has a mockup file that he wants Claude to work from. So far he has been describing the layout in long paragraphs. He has also heard that Claude can be hooked up to his team's Slack, and he has been searching the window for a place to do that.

In the Code tab of Claude Desktop, the **+** button next to the prompt box is the place to click. It gives access to four things: file attachments, skills, connectors, and plugins. Elliot attaches the mockup from there and writes a short instruction in place of the long description. For Slack, he looks under connectors in the same menu, since a Code tab session can connect external tools like GitHub, Slack, and Linear.